**The SDK thread helper after a user profile ID switch**

The SDK thread helper recovers when a Claude API message thread can't be continued because the user profile ID changed. The trigger is a switch between a `passthrough` ID, which stands for a company that buys API access from you, and any other ID or no ID. The continue request comes back with a `404` error, and the helper responds by replaying the conversation in a new thread. Using one `passthrough` ID throughout the conversation avoids the switch.